**Who actually makes the Dx Winforms plugin I see in the Claude marketplace, and what does the "Verified" label on it mean?**

DevExpress makes Dx Winforms, a plugin of skills for DevExpress WinForms controls such as the Data Grid, Charts and Scheduler. The Claude marketplace lists it under two categories, Engineering and Code, and shows its developer tier as Verified. That tier is a statement about the developer: Verified plugins come from developers whose identity Anthropic has verified. For Dx Winforms, the label therefore tells you that Anthropic has verified the identity of DevExpress as the developer behind the plugin.